Claude Sonnet 5.6 is the current Sonnet model on the Claude API and the successor to Claude Sonnet 5.5. Pricing is unchanged at $2 input and $10 output per million tokens (MTok), with cache reads at $0.10 per MTok. It offers 1M context and 128K max output. Thinking cannot be turned off on Claude Sonnet 5.6: the `between_tools` thinking type returns a 400. Effort defaults to `medium`, where Claude Sonnet 5.5 defaulted to `high`.